**`anthropic_workspace` data source: required argument**

`anthropic_workspace` is a data source in the Anthropic Terraform provider, the public beta provider that manages an Anthropic organization and Claude Managed Agents resources as code. Its schema has exactly one required argument, `workspace_id`, a String that holds the ID of the Workspace. Every other attribute in the schema is read-only, so `workspace_id` is the only value that a configuration supplies to it.